Priya, a backend developer at a logistics firm, is wiring up her first script to pull a list of her company's claude.ai conversations. Her HTTP client wrapper asks her to declare up front which headers are mandatory and which can be skipped, and she isn't sure how to fill that in.

The call she needs is the List chats endpoint of Anthropic's Compliance API, `GET /v1/compliance/apps/chats`, which lists chat metadata. Its header list is short. There is `anthropic-version`, a string, and there is `x-api-key`, a string marked optional. In her wrapper she can set `anthropic-version` on every request and treat `x-api-key` as a header that may be left off. A working request can carry `anthropic-version: 2026-10-21` as the version value, with the key sent in an `Authorization: Bearer` header and no `x-api-key` at all.